# Worked example: an MCP task that asks a question in Claude Code

A deployment tool on an MCP server has answered Claude Code's `tools/call` with the task `deploy-42`, using the MCP tasks extension. Partway through, it needs the user to confirm the target. The user is in an interactive terminal session.

1. **Polling starts.** Straight after the task answer, Claude Code sends `tasks/get` with `{ "taskId": "deploy-42" }` and repeats it each poll interval. Every reply has `"resultType": "complete"` plus `taskId`, `status`, `createdAt`, `lastUpdatedAt` and `ttlMs` (nullable). `statusMessage` and `pollIntervalMs` may be left out.
2. **The server asks.** One reply sets `status` to `input_required` and supplies `inputRequests`, an object whose keys the server picks. Here the key `confirm_target` maps to a `{ method, params }` pair whose method is `elicitation/create`.
3. **The person answers.** In an interactive terminal session, `elicitation/create` reaches a human.
4. **Claude Code returns the answer.** It calls `tasks/update` with `{ taskId, inputResponses }`, and `inputResponses` holds the request's result under `confirm_target`. Each key is answered a single time, and only 16 keys per task are honored; further ones are ignored.

**Variation: a request that can't be served.** When Claude Code cannot serve an entry in `inputRequests`, it asks the server to cancel the task. A question asked in a cloud session or claude.ai chat can't be answered there. `roots/list`, which Claude Code serves outside the cloud, shouldn't be relied on in those environments either.

**Variation: the user stops or leaves.** If the person or Claude stops the task while the server is connected, the server receives `tasks/cancel`. If the person just exits Claude Code, that message is not sent.